The office manager at a dental practice has built several routines in Claude around the practice's accounting data. He has learned that the old link to that data is going away, and he wants to know the order of steps for moving off it.

The Claude changelog of December 7, 2026 describes how to switch from the older Intuit QuickBooks connector to the new Intuit QuickBooks plugin. First, he adds the plugin from Plugins in Claude. Next, he connects the practice's Intuit account. Once he has switched, the changelog advises moving his automations and skills over and disconnecting the older connector. The move matters for his routines because the older connector stops working in January 2027, while the plugin is its replacement and keeps QuickBooks usable in Claude.